**`gateway.replicaCount` in the MCP tunnel Helm chart**

`gateway.replicaCount` is the Helm value that you choose for each cluster serving a Claude Enterprise MCP tunnel, and it defaults to 2. Each pod counts as one tunnel client. When adding a cluster to an existing tunnel, pick the value for every cluster so that all installs of the tunnel stack total at most three tunnel clients, including one for each Docker Compose host. Apply the change in each existing cluster whose count changes.